The Deprecated label on a Claude model carries a reliability warning from Anthropic. Requests to such a model still work, but deprecated models are likely to be less reliable than active ones, which are the fully supported and recommended models. Anthropic therefore advises moving workloads onto active models in order to maintain the highest level of support and reliability.